The minimum cacheable prompt length is the smallest prompt size that prompt caching can cache. On Claude Sonnet 5.5 (`claude-sonnet-5-5`), that minimum is 512 tokens. A prompt of 512 tokens or more satisfies the length requirement, and a shorter one is too small to be cached on this model.